**Comparison: capture-and-resume versus Resumable Messages (beta)**

The Claude Messages API has two ways to finish a streamed response that didn't complete. They are triggered by different events and need different requests.

| | Capture-and-resume (Claude 4.6 and later) | Resumable Messages |
| --- | --- | --- |
| Status | General recovery strategy | Beta; its steps apply only when the request enables it |
| Trigger | The stream is interrupted by an error | The stream reaches `max_tokens` or the server timeout, or it fails on a request that sent a resumption token |
| What you keep | The content received so far | The resumption token |
| What you send | A new request with a user message | A resuming request, or the same request again |

*Capture-and-resume.* Save everything that arrived before the error, put it in a user message of a new request along with an instruction to continue, and stream the rest. Streams with structured outputs or strict tools are excluded. When one of those breaks, discard the partial output and resend the request without asking Claude to continue.

*Resumable Messages, first case.* A stream that hits `max_tokens` closes with a stop reason. Look at the `message_delta` event. When it carries a resumption token, you can resume the stream. The server timeout belongs to the same case, although it sometimes ends in a `timeout_error` instead.

*Resumable Messages, second case.* Suppose you sent a request carrying a resumption token and its stream failed. The retry is a repeat: send that request again, with the token unchanged.

A request that doesn't enable Resumable Messages is not covered by either of these two cases.